**Q: I figured the effort setting has nothing to do with the advisor tool. Can I turn it down without anything changing there?**

They can interact. With the Claude API's advisor tool (beta, type `advisor_20260301`), the executor model does the main task and calls a stronger advisor model for strategic guidance. Lowering effort can make the executor call the advisor less often, so a change to effort may also change how much advice your agent receives. Measure this on your own models and workload. Run each effort level you are considering both with the advisor tool and without it, then compare the results before you settle on a configuration.